To map the data handling terms of Claude Managed Agents onto an application's API calls, start from the terms themselves. HIPAA is "Not eligible" across this beta product. Zero data retention (ZDR) has the same status, unless Managed Agents is self-hosted under Legacy ZDR. Calls fall under these terms when they go to any of these endpoints:

```
/v1/agents
/v1/sessions
/v1/environments
```